A company sells two products, a code-review bot and a meeting summarizer, and registered a separate app for each so customers can pay for Claude themselves. A shared internal tool asks whether a summarizer customer is still connected while using the bot's credentials. The token is valid, yet the answer is `403`.

Linked billing in Claude Platform OAuth (beta) ties these calls to the app named in `oauth_app_id`, which holds an app's client ID. Both the status check, `GET /v1/user_profiles/{id}`, and the unlink endpoint, `POST /v1/user_profiles/{id}/unlink`, return `403` when the caller isn't that app's operator service account. They also return `403` when the account is right but its token is limited to one session.

The tool therefore needs to authenticate as the operator service account of the summarizer app, using a token that isn't limited to a single session.